**Complete beginner here. In what order do I do things to see Inference hooks work end to end once?**

There are three steps, and your organization must be on Claude Enterprise.

1. Run a minimal AI security server, the service Anthropic asks for verdicts. It reads each request and answers `{"action": "allow"}`.
2. Expose it at a public `https://` URL. One way is a TLS-terminating reverse proxy on a host you control. A reverse-tunnel service won't work.
3. Ask your administrator to set that URL as the endpoint and run **Test connection**. The result reports the verdict your server returned, which here is allow.

This starter accepts every request, including unsigned ones. Add signature verification before you enforce anything with it.